**Installing a Claude Code plugin from a repository address**

Someone who has the git address of a plugin and wants to start using it immediately can hand that address to Claude Code in the terminal. SSH-style addresses starting with `git@` are accepted, as are `https://` URLs and the `owner/repo` shorthand, whether pasted or typed by hand. This ability arrived on December 4, 2026, when Claude Code 2.1.337 added the following command form:

```text
/plugin install <git address>
```